**I count denied tool calls by tallying `permission_denied` events, but sometimes the total is lower than expected. Isn't that event the record of denials?**

It isn't the authoritative one. `SDKPermissionDeniedMessage` in the TypeScript Agent SDK (`type: "system"`, `subtype: "permission_denied"`) is best-effort, and Claude Code occasionally records a denial without emitting it. It also skips denials decided on the `PreToolUse` hook path. For an accurate count, read `permission_denials` on the result message.

The event is meant for live display. It fires when the permission system denies a tool call without an interactive prompt, which lets your UI show the denial as it happens instead of only seeing the `is_error` tool result afterward. Which denials it covers depends on how the run handles permission prompts.